**My Claude Code mod stopped loading after I split its startup code into two tidy handlers. The error is `on("session.start") is registered twice without a matcher`. What did I do?**

You called `on` twice for `session.start`, and neither call had a matcher, the filter object that can be passed as the second argument. A mod has to register each event once per matcher, and breaking that rule here makes the module fail to load.

Merge the two handlers so that everything your mod does at session start lives in a single hook. Registering one event several times is fine when the matchers differ, as with `on('tool.call', { tool: 'Bash' }, hook)` alongside `on('tool.call', { tool: ['Edit', 'Write'] }, hook)`, where `hook` is your handler function.